**Stopping preview scripts when computers run Desktop before v5.1231.0**

On computers with Claude Desktop older than v5.1231.0, `disableRemotePreviewScripts` alone doesn't cover the Browser pane's HTML previews in SSH and WSL sessions. Administrators can either update the app or add a second key, `disableBrowserExternalNavigation`, with the value `true`. That second key removes external site browsing from every computer it reaches, so review how it changes Cowork and chat first. For HTML files in the file pane, updating is the only route, because neither key takes effect there below v7.37095.0.